**Q: Several teams at my company want to add capabilities to one shared agent. Does Anthropic's single-agent-loop-kit have anything for organizing that?**

Yes. The GitHub repository anthropics/single-agent-loop-kit includes a template at `skill/templates/CONTRIBUTING-skills.md`, titled "Contributing skills and tools to the agent." It is written for the case it sums up as "One agent, many teams." The file does two jobs: it states who owns what, and it lists what has to be true before a new skill or tool ships. The kit tells you to adapt the names and paths to your own repo. The kit's README labels the repository a reference implementation that is not maintained and not accepting contributions.